Marcus has just joined a manufacturer's legal department as a paralegal. A scanned records demand from an outside lawsuit is sitting in a folder, and he wants to know how to start Claude on evaluating it.

In the litigation-legal plugin of Anthropic's claude-for-legal repository, the matching skill is subpoena-triage. Its description says to use it when the user says "we got a subpoena" or "served with a subpoena", or shares a subpoena, a CID (civil investigative demand, issued by a regulator) or a third-party document request to evaluate.

The skill is invoked as `/subpoena-triage`, and its argument hint is:

```
[path-to-subpoena] [--slug=custom-slug]
```

Marcus supplies the location of the scanned file as the first argument. If he wants to choose the short name used for this item's folder, he adds `--slug=` followed by that name.